Replacing the connect token on a Helm install of a Claude Enterprise MCP tunnel, as part of a domain or ID fix, leaves an old Kubernetes Secret behind. It is removed in step 4 of the cleanup, while the `mcp-tunnel` Secret has to remain. To target the right one, use the name you wrote down before switching to the new Secret, which came from `tunnel.connectTokenSecret`. For research preview tunnels, releases before 3.0.0 are not covered.